The onboarding script that a Model Context Protocol (MCP) contributor built could add a person and create their resources in one run. Then a maintainer stepped back, and the script had no way to reduce permissions, hand things to a successor, or delete leftovers. By the standard of the MCP Infrastructure Working Group, which builds the project's shared automation, that script covers only part of the job. One of the group's success criteria is that automation supports access changes, ownership transfers, and cleanup as well as initial setup. The criterion allows that some steps may stay manual, on the condition that steps still needing manual action are documented. To meet it, the contributor adds the three missing paths and writes down each step that a person must still perform.